**When the identity provider refuses a numeric loopback address**

Browser sign-in to Claude Desktop keeps failing at a school district, because its identity provider will register a return address only if the host is `localhost`. The app sends `127.0.0.1`.

Claude Desktop v2.110.0 (2026-09-15) addressed this by adding `redirectHost` to three sign-in objects: `bootstrapOidc`, `inferenceGatewayOidc` and `inferenceVertexWorkforceOidc`. It accepts `127.0.0.1` (the default) or `localhost`, and sets the host named in the browser sign-in's redirect URI, `http://<host>:<port>/callback`.

The district's administrator adds this field to the sign-in object in use:

```json
"redirectHost": "localhost"
```

She then registers exactly the URI in use with the identity provider, here `http://localhost:<port>/callback` with the actual port.

Older devices remain a problem. Releases before v2.110.0 ignore the value and keep using `http://127.0.0.1:<port>/callback`, so a `localhost`-only registration still fails sign-in on them until they update.